**`search_meetings`: parameters and scope**

`search_meetings`, a tool of the Zoom MCP server bundled in the partner-built Zoom plugin for Claude, has five key parameters in the catalog of the plugin's `zoom-mcp` skill: `q`, `from`, `to`, `page_size` and `next_page_token`. The catalog marks required parameters with an asterisk, and none of these five carries one. The OAuth scope the tool needs is `meeting:read:search`.

```text
search_meetings
  q: "Q4 planning discussion"
  from: "2026-03-01"
  to: "2026-03-06"
```